**Coming from Python, I've been hunting for the Ruby method that gives me the tool results so I can edit them. What's it called?**

Ruby has no equivalent of Python's `generate_tool_call_response()`. The tool runner (beta) in the Claude Ruby SDK offers no hook that returns tool results. It runs the tools Claude calls and appends their results to the conversation automatically.

You can still reach them in time. Once `runner.next_message` returns, the turn's tool results are the last entry in `runner.params[:messages]`, as a user-role message. Fetch it with `runner.params[:messages].last` and make your changes there, for example adding `cache_control` for prompt caching, before the next request sends the results to Claude.